**Q: Claude Models on Google Cloud (Anthropic managed), Java: which dependency, is it stable, and what's the import for Google credentials?**

Use `anthropic-java-google-cloud`, which is in beta. It is a separate artifact from `anthropic-java-vertex`, so don't substitute one for the other. Like every platform artifact in the Anthropic Java SDK, it sits next to `anthropic-java` and shares its version:

```groovy
implementation("com.anthropic:anthropic-java:3.24.0")
implementation("com.anthropic:anthropic-java-google-cloud:3.24.0")
```

As for credentials, the `GoogleCredentials` class is not under `com.anthropic`. Its package is `com.google.auth.oauth2`, so the import reads:

```java
import com.google.auth.oauth2.GoogleCredentials;
```